A Claude Code conversation keeps running on one and the same system prompt from its first request up to the point where it is compacted. That holds across turns within a launch, and it also holds across launches: someone who closes the terminal and picks the conversation up again gets the prompt that was recorded at the start. The flags for returning this way are `--continue` (the most recent conversation in the current directory) and `--resume` (a session chosen by ID or name). This is the default whenever system prompt recording is active for the session.